**Scanning a week of history to return five minutes**

Jonas wraps two systems in one server: a Kafka topic and an old log that can only be read from front to back. When a client returns after a week and asks for only recent items, reading the old log is slow.

He is implementing `maxAgeMs` from the Model Context Protocol (MCP) Events extension (SEP-3415, created 2026-10-05, status Final), which sets a replay floor of `now − maxAgeMs`. Servers whose upstream supports time-addressed reads SHOULD seek directly, using for example Kafka `offsetsForTimes`, Gmail `after:` or Slack `oldest=`. Others MAY replay from `cursor`, the client's saved position, and discard events whose `timestamp` is older than the floor.

When that scan would be prohibitively expensive, such as a week-old cursor with `maxAgeMs: 300000`, Jonas's server MAY instead reset to now and return `truncated: true`, the signal that events were skipped.